**Cowork approval modes on Team and Enterprise plans**

Approval modes in Claude Cowork control when Claude asks before acting, and on Claude Team and Enterprise plans an admin decides which ones members get. **Automatically approve** appears unless it's off for the organization. **Skip all approvals** works the other way and appears only after an admin allows it. When neither is available, the approval mode picker, normally below the message box on accounts with separate **Chat** and **Cowork** options, doesn't appear at all.